Tomás organises three amateur cycling races a year and would like a separate mailbox for each one, opened when registration starts and removed once the race is over. The AgentMail connector in the Claude marketplace, which gives AI agents their own email inboxes, has five inbox tools that cover that cycle. An agent opens a new mailbox with `create_inbox`. It sees every existing one with `list_inboxes` and fetches a single one with `get_inbox`. Changes to an inbox go through `update_inbox`, and `delete_inbox` removes one. These correspond to the five inbox operations AgentMail exposes over MCP: create, list, get, update and delete. Tomás can ask in Claude for a fresh inbox in spring and for its deletion after the finish line closes.